Kilo by Anaconda describes its governance as built in. Per its Claude marketplace listing, an organization sets three things once: model allowlists, regions and team budgets. The listing also says SSO, OIDC and SCIM are already set up. The stated result is that developers using the AI coding agent can work with approved models without filing a request.